**Denying a blocked site or command from the keyboard**

When Claude Code presents a blocked site or a blocked command and you want to refuse it and move along to the following prompt, a single shortcut handles both parts. It was among the additions in version 2.1.353, which was released on December 18, 2026. The keys to press are `ctrl+x d`.